An operations team wants an Approve and a Reject button in its admin panel for moments when a cleanup agent pauses before a tool call. At night nobody watches the panel.

Claude Managed Agents takes the decision as a `user.tool_confirmation` event. It names the paused call through `tool_use_id`, set to the `id` of the tool-use event whose `evaluated_permission` is `"ask"`, and carries a `result` of `"allow"` or `"deny"`. With the Anthropic Python SDK:

```python
client.beta.sessions.events.send(
    session_id=session.id,
    events=[{
        "type": "user.tool_confirmation",
        "tool_use_id": event.id,
        "result": "allow" if approve(event) else "deny",
    }],
)
```

The developer writes `approve()`. It can ask a person through the buttons or apply the team's own rule. For unattended night runs the answer should be `"deny"`, and the client should never answer `"allow"` to every paused call.